**`BASH_DEFAULT_TIMEOUT_MS` and auto-backgrounded bash commands in Claude Code**

`BASH_DEFAULT_TIMEOUT_MS` is the environment variable that Claude Code 2.0.19 named for customizing how long-running bash commands are automatically backgrounded. That version, released on October 15, 2025, changed what happens to a bash command that runs for a long time: Claude Code started moving it to the background automatically, where previously it would have killed the command.